A person who wants to ask a data question in Claude and receive an answer with interactive charts, tables and citations has a connector meant for that job. It was among the nine interactive connectors, tools that appear in the conversation through MCP Apps, that Anthropic listed on January 26, 2026. The connector in question is Hex.